A developer at a catering company calls her plugin `Menu_Planner`, after its repository, and the upload comes back with `400`.

The Plugins API for Claude Enterprise organizations requires exactly one manifest in each plugin or version upload, located at `.claude-plugin/plugin.json`, and it must declare a `name`. That name can be up to 64 characters of lowercase letters from any alphabet, digits and hyphens. Capitals, spaces, underscores and other punctuation are rejected, so `Menu_Planner` fails twice over. Two more manifest fields have length caps: `displayName` at 64 characters and `description` at 500. A manifest that satisfies these rules:

```json
{
  "name": "menu-planner",
  "displayName": "Menu Planner",
  "description": "Drafts weekly catering menus."
}
```

Because any alphabet counts, the company's French team could use a lowercase name such as `menu-été`.